Zoho Billing is a connector listed in the Claude marketplace at claude.com/marketplace/plugins/zohobilling. Its listing describes the product as the Zoho Billing MCP Server and says that it "lets AI assistants access and manage billing and subscription data using natural language." The listing also refers to it as the Zoho Billing MCP connector, and it offers an "Add to Claude" link.